The Claude for Financial Advisors security policy covers the contents of one GitHub repository, anthropics/claude-for-financial-advisors. Those contents are the skill, agent and connector definitions that make up the plugin. Two kinds of vulnerability fall outside that scope: flaws in the third-party services that the connectors reach, and flaws in Claude itself. Anthropic's policy says that these should be reported to their respective maintainers.